**A plugin's server runs in Claude Code but not in chat**

Suppose your Claude plugin's MCP server starts in Claude Code, yet in chat on claude.ai it never does. If the server is local, meaning the app launches it as a command, this is intended behavior, because chat ignores local MCP servers. Agents and hooks go missing from chat without an error too, except in the unified Claude experience that combines chat and Cowork. Whenever one surface lacks a component that another has, compare the symptom with what each Claude app loads before spending time on debugging.